The ClinicalTrials.gov connector for Claude serves several industry roles. Pharmaceutical and biotech companies analyze competitor pipelines and benchmark study designs with it. Protocol writers and clinical operations teams benchmark endpoints, design eligibility criteria and estimate enrollment timelines. Regulatory affairs professionals verify trial registration compliance and find precedent trials for regulatory strategy. Medical affairs teams and health economists identify gaps in clinical evidence and support payer value dossiers with trial data.